Ten top-level fields make up a Claude Code Analytics API record, which helps when defining a type for the parsed JSON. Three of them hold measurements: two objects named `core_metrics` and `tool_actions`, plus an array named `model_breakdown`. The remaining seven say when, by whom and in what setting Claude Code was used. They are `date`, `actor`, `organization_id`, `customer_type`, `subscription_type`, `terminal_type` and `is_remote`, and they are known as dimensions. This Admin API delivers the records inside `data`.